After a company-wide move of design work, an illustrator reports that one moved project lacks a few files. The administrator wants to know whether the person who started the move chose to leave some behind.

She can check the Compliance API activity `design_systems_migration_started` (`GET /v1/compliance/activities`), which records a member starting a run that publishes Claude Design projects as claude.ai artifacts. Its `omits_unsupported_files` field is true when the member who started a migration of the whole organization chose to publish projects without the files a claude.ai artifact cannot hold, where those files were all that kept a project from being published whole.

Otherwise the field is absent, including on activities recorded before it existed. Absence does not prove that every file arrived, because a migration can leave files out in other ways that this field does not record.